**Telling an MCP client which page the user should open**

To send a user to an external page, a Model Context Protocol (MCP) server has to state the destination, explain why the visit is needed, and mark the request as URL mode. In specification version 2026-07-28, the destination goes in a string parameter named `url`, which MUST be a valid URL. The explanation goes in `message`, and the marker is `mode: "url"`. None of the three may be left out of the `params` of a URL mode `elicitation/create` request:

```json
{"mode": "url", "url": "https://mcp.example.com/ui/set_api_key", "message": "Please provide your API key to continue."}
```